An engineer at a travel startup, Amara, drafted what looked like a tidy plan for her itinerary-research agent: let the conversation grow, catch the Claude API error that says it is too big, and only then ask Claude to condense it.

That order fails. Server-side compaction, the beta feature (header `compact-2026-09-04`) that swaps older messages for a summary Claude writes, requires Claude to read the whole conversation to summarize it. The summary has to be requested while there is still room in the context window, and waiting for the error leaves it too late.

Amara should choose her own token limit and set it well below the context window. After each response, she adds `input_tokens` and `output_tokens` from the `usage` field, which gives roughly the size of the next request. Once that total passes her limit, she asks for the summary.